# Runbook: PHI was posted where Claude Tag can read it

Claude Tag, the Claude app for Slack channels, is not covered by Anthropic's Business Associate Agreement. Use this runbook when protected health information (PHI) appears in a channel where Claude is turned on, in any public channel of the connected workspace, or in a private channel Claude has been invited to.

1. **Report.** Tell your organization's HIPAA privacy officer and follow your incident process.
2. **Delete the Slack message.** This alone doesn't clear it from a transcript Anthropic has already stored.
3. **Remove the channel's scope** if Claude is turned on in that channel. An Owner should do this immediately: on the **Channels** tab under **Claude's access**, open the channel's page and choose **Remove this scope** from the **⋯** menu, if the menu lists it. This deletes the channel's transcripts and memory.
4. **Check workspace memory** if that channel is public. Workspace notes Claude saved from it are stored with the workspace and survive step 3. An Owner opens the workspace's page on the **Channels** tab, chooses **View memory files** from the **⋯** menu, and deletes every note holding the information. A deleted note leaves what Claude reads in all channels right away.
5. **Email privacy@anthropic.com** to request deletion of retained data that steps 3 and 4 don't delete. That includes the workspace's stored memory and any transcript in another channel whose session found the message through search. State the workspace, the channel, and the time of the message.

**Afterward.** With Claude off by default on the **Slack** page, step 3 also turns Claude off in the channel, which inherits that off setting. To restore it, set the channel up again on the **Channels** tab and turn on **Enable Claude Tag in this channel**.